The words "I don't know" are no longer allowed in one university executive's household, on the grounds that his sons, aged 20 and 18 when he spoke, can reach far more information than any earlier generation could. He traced the change from the encyclopedia that marked the limit of knowledge in his late 1970s and '80s childhood, through Google and Wikipedia, to AI. The executive was Jeff Rubin, who led Syracuse University's rollout of Claude and spoke to Anthropic about it.